**Size limits for uploaded plugins under skill scanning**

*Q: Do uploaded plugins share the 1 MB cap that skills have? Claude Desktop on 3P, scanning enabled.*

Plugins have their own limits, which Claude Desktop on third-party (3P) applies from version 20.10192.0. The app won't save an uploaded plugin with more than 3.2 MB of text. Before Claude Desktop 20.12914.0 that total is lower: 1 MB, or 400 KB when your model list has no model that allows larger skills (examples of such models are Claude Opus 5.5 and Claude Sonnet 5.5).

A separate limit covers single files. One text file of about 1 MB or more gets the plugin refused, and the threshold drops to about 400 KB if the model list has no model that allows larger skills.